**How does the agent's screen actually talk to Zoom Phone in a CRM integration?**

The phone skill of the partner-built Zoom plugin, in Anthropic's knowledge-work-plugins GitHub repository, describes a chain of three front-end pieces. The user or agent UI communicates with the Smart Embed iframe, which is served from applications.zoom.us, by means of postMessage events. The iframe then hands an event stream and call controls on to a CRM web app. That CRM web app has two jobs in this design: it serves as the event bridge, and it holds the UI state. So the path runs from the agent UI, through the Smart Embed iframe, to the CRM web app.